**The token that outlives its credential**

An agent on Claude Managed Agents (beta) may use a stored secret to fetch a token from a service. If you later archive or delete that credential, or the vault containing it, running sessions lose the secret with no restart, possibly after some delay. The fetched token is unaffected and remains in the sandbox. Interrupt those sessions as well, and whenever exposure of the key is possible, go to the issuing service and rotate the key there.